**Which inputs does Get Service Account take?**

*I'm writing a thin wrapper around the Claude API's Get Service Account endpoint. What arguments should my function expose, and is the version header mandatory?*

The endpoint, `GET /v1/organizations/service_accounts/{service_account_id}`, has one path parameter: `service_account_id`, a string holding the ID of the service account (it starts with `svac_`). It also accepts an `anthropic-version` header, which is a string and is optional. An example value is `2026-10-21`. Your wrapper can therefore take the ID as its required argument and treat the version as optional. It also has to supply credentials: an OAuth access token with the `org:admin` scope, sent as `Authorization: Bearer <token>`. Admin API keys are not accepted here.